Kenji does bookkeeping for three crypto clients and switches between them during the day. He worries about building accounting rules against the wrong company's data by mistake.

The `tres-erp-rule-suggestions` skill, from the TRES Finance plugin for Claude Code, addresses this in Step 1. Before fetching anything else, it tells Claude to validate the connection to the tres-finance MCP server and identify the organization with this GraphQL query:

```graphql
query { viewer { orgName displayName organizationSettings { calculateCostBasisByInternalAccount costBasisStrategy } } }
```

The result gives the organization's name, its display name and its cost basis settings. If the MCP is not connected, or the organization returned doesn't match the one Kenji means, Claude is to ask him to reconnect. He doesn't pass a client name on the command line either: the org name comes from `get_viewer`, so no CLI argument is needed.